**"Web session" and "Claude Code on the web"**

"Web session" is a former Claude Code term, and the current term is cloud session. "Claude Code on the web" was once also used as a name for any cloud session, and that broad usage is retired too. The phrase still exists with a narrower meaning: it now names only the browser surface at claude.ai/code. A surface is any place where you access Claude Code, such as the CLI, VS Code or Desktop.